A deleted worktree doesn't stop a Claude Code session from resuming. The worktree is the separate git working directory the session was tied to. If that directory no longer exists when you resume, Claude Code does three things: it resumes the session in the directory you launched Claude from, it tells you the worktree is gone, and it clears the session's worktree binding.